# Command card: terminal work with the Anthropic Terraform provider

These commands cover a person running Terraform by hand against the Claude API. A *profile* is a named credential, and the *active* profile is the one that the provider finds by itself.

**Sign in**

```bash
ant auth login
```

Every login makes its own profile active, so no environment variable has to point at it.

**Clear competing variables**

```bash
unset ANTHROPIC_API_KEY ANTHROPIC_AUTH_TOKEN
```

A variable that comes earlier in the credential lookup order takes precedence over a login. The provider switches to it silently. Setting `profile` in the provider block is the only protection: that block then uses the named profile every time and ignores all other credentials in the environment.

**Sign in as an organization admin**

```bash
ant auth login --profile admin --scope org:admin
```

This command is for organization admins, and it leaves `admin` as the active profile. With this login, one apply at the terminal can create a pipeline's service account, federation issuer and federation rule.

**Look up GitHub IDs for the CI identity example**

```bash
gh api repos/example-org/research-agents --jq '.id, .owner.id'
```

Substitute your repository's full name. Two numbers come back. The first is the repository ID, which goes in `github_repository_id`. The second is the owner ID, which goes in `github_repository_owner_id`. Declare both Terraform variables as strings, even though the IDs are numeric.

**Leave the admin profile**

```bash
ant profile activate default
```

Until you run this, `admin` remains active for later Terraform commands.